**Building a timeline for a project that no longer loads**

A museum's digital team keeps a page listing the Claude projects behind each exhibition. One entry now fails to load, and the curator asks whether somebody removed it.

The Compliance API answered with a project-not-found 404 (`not_found_error`). The way to explain it is through the Activity Feed, the Compliance API's record of events, read at `GET /v1/compliance/activities`. The feed goes on exposing a project's lifecycle events after the project itself has disappeared, so the developer can check the ID against recent `claude_project_created` and `claude_project_deleted` activities.

A `claude_project_deleted` activity for that ID answers the curator's question. Its absence proves less. If the organization's retention policy deleted the project, the Activity Feed holds no `claude_project_deleted` activity for it. The 404 can also appear for a project that still exists, because the API doesn't return every project in the new projects experience.